A data-problem count that disagrees with the number of problems listed beneath it is the named defect to watch for in the overnight plant report. Since no one observes an unattended run, the numbers must be checkable afterward: counts are printed from computations and recorded with their filters, and trend points are recorded with their underlying records. The `morning-plant-pulse` skill in the Claude for Manufacturing plugin keeps this evidence in the figures block, shipped with the structured dataset.